LawVu's integration for Claude lists several tools beyond those named for matters and contracts. Its Claude marketplace page includes:

- `get_article`
- `list_articles`
- `create_task`
- `add_field_option`
- `get_my_profile`
- `explain_tool`

LawVu is a unified platform for in-house corporate legal teams that combines matter management, contract lifecycle management, spend, intake, documents and a knowledge base.